Copying Claude Desktop's own saved configuration files from one device to another, or into another user account, is not a way to move a configuration, and administrators should avoid it. When a configuration built on one machine is needed on a second one, open the app's configuration window, select the configuration in the top-right picker, and click **Export**.